**Steps for writing a 3P update with the internal-comms skill?**

There are four, laid out in the 3P (Progress, Plans, Problems) guide in Anthropic's anthropics/skills repository. First, Claude clarifies scope by confirming the team name and time period, usually the past week for Progress and Problems and the next week for Plans. Second, it gathers information, using available tools or asking the user directly. Third, it drafts the update according to the guide's strict formatting guidelines. Fourth, it reviews the draft to ensure that it is concise, meaning 30–60 seconds to read, and data-driven.